A developer building on Vertex AI who wants Claude's server-side web fetch tool will find that Vertex does not support it. The choices then are to use the first-party Claude API surface, where web fetch is GA, or to redesign that part of the application without the tool. Confirming platform availability before writing the code exposes such gaps early, and the same confirmation belongs in any project aimed at Bedrock, Foundry or Claude Platform on AWS.